**MCP sampling: text only?**

No. With Sampling in the Model Context Protocol (MCP), where a server obtains language model generations by way of the client, the server can request text, audio or image-based interactions. It can also optionally include context from MCP servers in its prompts.

Two cautions apply. The whole Sampling feature is deprecated as of protocol version `2026-07-28`, so new implementations SHOULD NOT adopt it and existing ones SHOULD move to LLM provider APIs. The context option carries its own deprecation too: servers SHOULD avoid the `includeContext` values `"thisServer"` and `"allServers"`, and SHOULD NOT use them unless the client declares the `sampling.context` capability.